**Custom roles (Claude Enterprise plans only)**

Custom roles let a Claude Enterprise organization control feature access at the group level. They are offered on Enterprise plans only, so Team plans don't have them. A member whose role is set to "Custom" has no default permissions. That member's access is determined entirely by the custom roles assigned to the groups they belong to.